**Guaranteeing that verification happens**

An organization may need certainty on two points about Claude's coding sessions: that no task is reported done until it has been verified, and that test files cannot be edited by the agent while it is fixing code. These are the enforced controls in the governance guidance of Claude Academy's AI-native SDLC playbook. For organizations that want them guaranteed, the playbook's answer is to implement each of the two as a hook.